**Where does Claude learn what my company sells when it runs the Common Room contact-actions skill?**

The skill calls this "company context": what your company sells and who it sells to, its ICP. Claude is told to load it only when a step uses fit, ICP or positioning, and to skip it for plain lookups. The lookup follows a set order. Claude first reads `Me.company`, which gives the company's name, domains and a summary. If that field is empty, it looks the company up as an Organization in Common Room, and then searches the web. Only when neither helps does it ask you, and the skill limits that question to once per session.